**Post-incident note: the second terminal that was still an admin**

*What happened.* Marco, an admin of a Claude Console organization, opened a dedicated terminal for member management and signed in with the `ant` CLI:

```bash
ant auth login --profile admin --admin
```

He finished, closed that terminal and went back to another window for project work. Later he ran `ant profile list` there and saw the asterisk, which marks the active profile, next to `admin`.

*Why.* The login command does more than fetch a credential. It also makes the named profile the CLI's active one, and other shells use that profile too. Any client in them that follows the active profile, such as `ant`, could have run as an admin the whole time.

*Why it mattered.* The `--admin` flag adds the `org:admin` scope on top of the scopes a sign-in already requests. His everyday sign-in worked in one workspace. This one could make changes across the organization.

*Fix applied.* Marco's earlier active profile was `default`, so he restored it and then discarded the admin credential:

```bash
ant profile activate default
ant auth logout --profile admin
```

The second line was a separate decision. Reactivating `default` leaves the `admin` credential on disk. He didn't need it for his next admin session, so he logged the profile out, which revoked its tokens on the server and deleted the credential.

*For teammates with a single profile.* They have nothing to switch back to. They run `ant auth logout --all`, which revokes the tokens on the server and removes every profile and credential, so that `admin` doesn't remain active.